**Per-plugin `.gitignore` files in claude-for-legal**

The per-plugin `.gitignore` files in Anthropic's `claude-for-legal` repository, a Claude Code plugin marketplace with twelve first-party legal plugins, differ slightly from one plugin to another. The repository's `CLAUDE.md` places them under the heading "Things to leave alone" and describes the differences as "Probably intentional". Its instruction to contributors is to ask before unifying the files.